**Q: What should I expect on screen once the `ip-legal` plugin finishes building my portfolio register for the first time?**

After writing `portfolio.yaml`, the initialise mode of the `/ip-legal:portfolio` skill in Anthropic's claude-for-legal repository shows a summary. It counts assets by type, splitting trademarks into registered and pending, and patents into granted and pending. It then counts deadlines computed, assets to confirm with foreign associates, and unknown assets whose key dates should be filled in before you rely on reports. The last line points you to the report command.

```
Portfolio register initialised.

Assets: [N]
  Trademarks: [N]   ([N registered] / [N pending])
  Patents:    [N]   ([N granted] / [N pending])
  Copyrights: [N]
  Designs:    [N]
  Domains:    [N]

Deadlines computed: [N]
Agent-managed / jurisdiction TBC: [N] — confirm with foreign associates
Unknown (missing key dates): [N] — fill in before relying on reports

Run /ip-legal:portfolio --report to see what's due.
```